Ravi's mobile app depends on a shared components library in a separate folder. He has been copying library files into the app's folder so Claude can work on both.

The Claude Desktop Code tab lets a local or SSH session work with additional folders, added at either of two moments:

- **Before the session starts**: list the folders under **Folders** when creating or editing a saved environment, then start the session from that saved environment.
- **While the session runs**: click **+** next to the prompt box and select **Add folder**.

A folder added mid-session with **Add folder** gets no worktree, the isolated Git copy of a project that the **Worktree** option creates. Claude works in that folder itself, so edits go into Ravi's real library folder. Because he needs the library every day, listing it under **Folders** in a saved environment suits him.